Viewed one at a time, the single-property websites from a real estate tool look fine. Viewed as a batch of thirty, they share one typeface and one mood, from beach cottage to downtown loft. The tool generates each site in a separate call to Claude Opus 4.6.

Anthropic's sample `<frontend_aesthetics>` system prompt snippet addresses sameness across generations by naming it. The snippet tells Claude that it tends toward generic, "on distribution" outputs, and it closes with this paragraph:

```text
Interpret creatively and make unexpected choices that feel genuinely designed for the
context. Vary between light and dark themes, different fonts, different aesthetics. You
still tend to converge on common choices (Space Grotesk, for example) across
generations. Avoid this: it is critical that you think outside the box!
```

Space Grotesk is the snippet's example of a repeated choice. The developer includes the snippet in the system prompt of every call, so each listing's request asks for varied fonts, themes and aesthetics suited to that property.